In a district Claude for Teachers organization, admins hold controls that an individual teacher account lacks. They choose which features, models, and connectors teachers can use, and they can manage members and roles. The district's primary owner has a further power over content: turning on the Compliance API, which can then be used to read or delete the chats, files, and projects of any member.